**Headers done, now what goes after `-d`?**

*Okay, so I've got curl pointed at Claude with my `ant` CLI login, which felt like a win! But I'm staring at the data flag with no idea which fields to write. What does Anthropic's own example send?*

It sends a JSON object with three fields to the Messages API endpoint, `https://api.anthropic.com/v1/messages`. `model` is `claude-opus-5-6`, `max_tokens` is 256, and `messages` is an array with a single entry whose `role` is `user` and whose `content` is `"hi"`:

```bash
curl https://api.anthropic.com/v1/messages \
  -H "Authorization: Bearer $(ant auth print-credentials --access-token)" \
  -H "anthropic-version: 2026-10-21" \
  -H "content-type: application/json" \
  -d '{
    "model": "claude-opus-5-6",
    "max_tokens": 256,
    "messages": [{"role": "user", "content": "hi"}]
  }'
```

The `Authorization` line pulls the access token from your `ant auth login` session.